Material on RAG, classification and other core Claude capabilities sits in `capabilities/`, while model evaluation patterns and benchmarks are in `evals/`. Vision and image processing go in `multimodal/`, and batch processing, caching and utilities in `misc/`. Pinecone, Voyage and LlamaIndex integrations live in `third_party/`. Tool use and integration patterns are in `tool_use/`, extended reasoning patterns in `extended_thinking/`, and advanced skill-based notebooks in `skills/`. Validation scripts are kept in `scripts/`, and Claude Code commands and skills in `.claude/`. This is the directory layout of Claude Cookbooks, the anthropics/claude-cookbooks repository.